**`Access-Control-Allow-Headers` for Claude Office add-in connectors**

`Access-Control-Allow-Headers` on a connector (remote MCP server) must list each request header that the Claude for M365 add-ins send to it on Bedrock, Vertex AI, Foundry, or an LLM gateway:

* `content-type` and `mcp-protocol-version`: always
* `mcp-session-id`: after the server returns a session ID
* `authorization`: after an OAuth sign-in, or when set in `headers`
* each name in the `headers` field of the server's entry: always

Under the Fetch specification, the `*` wildcard doesn't cover `Authorization`, so name it explicitly if the server receives it.